**Runbook: supplying the workspace to the beta cloud clients in C#**

Two platform clients in the Anthropic C# SDK are in beta and take a workspace ID. Use this procedure when configuring either one.

**Step 1: confirm which offering you run.** Each of these clients has a neighbor on the same cloud that ships in another NuGet package.

- Claude Platform on AWS uses `AnthropicAwsClient` from `Anthropic.Aws`. Amazon Bedrock is served by `Anthropic.Bedrock`.
- Claude Models on Google Cloud (Anthropic managed) uses `AnthropicGoogleCloudClient` from `Anthropic.GoogleCloud`. The Google-managed offering is served by `Anthropic.Vertex`.

The remaining steps apply to `AnthropicAwsClient` and `AnthropicGoogleCloudClient`.

**Step 2: pick code or environment.** Both clients accept the workspace either way.

| Client | In code | Environment variable |
| --- | --- | --- |
| `AnthropicAwsClient` | `WorkspaceId` on the client | `ANTHROPIC_AWS_WORKSPACE_ID` |
| `AnthropicGoogleCloudClient` | `WorkspaceId` on `GoogleCloudClientOptions` | `ANTHROPIC_GOOGLE_CLOUD_WORKSPACE_ID` |

**Step 3: check where the property sits.** The name `WorkspaceId` is shared, but its location differs. On AWS it belongs to the client itself. On Google Cloud it belongs to the options value, which is optional.

**Step 4: don't confuse this with `FromEnv()`.** Two other clients have helpers by that name, and those helpers concern credentials. `AnthropicBedrockClient` accepts `AnthropicBedrockCredentialsHelper.FromEnv()`, and Microsoft Foundry's `AnthropicFoundryClient`, from `Anthropic.Foundry`, accepts `DefaultAnthropicFoundryCredentials.FromEnv()`. Explicit credentials are an alternative for both.

**Step 5: record the beta status** of the client in the deployment notes.